A token copied with a stray space at its end can't be stored as is in a `bearer` credential of a Claude Tag Bundle, and a space at the start is also ruled out. The stored text must also be the whole header content, scheme included, for example `Bearer YOUR_TOKEN` for `Authorization`. Both requirements of the Claude Tag API (beta, Claude Enterprise organizations only) concern the same field of each header object, `value`.